Nobody on the three-person team at a language-tutoring marketplace has ever run a certificate authority. They want claude.ai to reach their lesson-scheduling MCP server on Kubernetes, and one developer has begun pasting together OpenSSL commands to make certificates by hand.

With an MCP tunnel in Claude Enterprise, that work can be handed to the tunnel stack. The stack's proxy, `mcp-proxy`, needs a server certificate from a certificate authority (CA) that the tunnel trusts. The stack's setup component can create both the CA and the certificate, then add the CA to the tunnel through the tunnel certificate API, which is in beta. It does this with a setup token that an Owner creates in claude.ai.

The trade-off is that the CA key is in the deployment. Installs with `kubectl apply` or Kustomize can't take this route, since they need your own server certificate.